# How to Check and Trim Context in a Long Claude Code Session

This routine suits a Claude Code session you have been working in for a while. It measures the context window (the finite space for Claude's working memory), frees some of it, and measures again.

**1. Measure.** Run:

```
/context
```

The command reports the overall size of your context, lists the categories using the most space, and draws a graphic of the breakdown. Note which category is largest.

**2. Free space.** The command to run depends on what comes next.

- When you are staying on the same feature and pressing against the limit, run `/compact`. It summarizes the work so far, which keeps the context relevant to that feature. Some details may not survive the summary.
- When the next task is something new, run `/clear`, which removes everything.

**3. Measure again.** A second `/context` shows what changed.

**4. Review your MCP servers.** An MCP server is a connection that gives Claude Code additional tools. By default, a connected server places only its tool names and its instructions in context, and the full details of a tool are loaded at the moment Claude needs that tool. That default limits what is loaded up front, but every server still occupies some space. If you have servers configured for purposes that have nothing to do with the current project, consider turning them off.